One full sentence of 18–30 words, containing both the number and the reason for it, is the required form of a "Key findings" bullet after a trial forecast report has been copy edited. Those bullets are reworded but retained, while the headings and their levels, the tables, figures, captions and `$$ … $$` equations all stay in the text. This is what Anthropic's Clinical Trial Forecast skill asks of Claude in its copy-editing prompt, `copyedit_section.md`.